**`-p`, `-i` and `AllowTcpForwarding` when forwarding a port**

The `-p` and `-i` options supply an SSH port and a key to the command that forwards a dev server's port from the remote machine of a Claude Desktop SSH session. Add either one to the base command only if your connection needs it:

```bash
ssh -N -L 3000:localhost:3000 devbox
```

`AllowTcpForwarding` is a setting in `sshd_config`. When `ssh` prints `open failed: administratively prohibited`, ask the machine's administrator to enable it.